Showing a CDN-hosted picture in an MCP-app widget works best when the server does the fetching. The tool handler downloads the image and places it in the tool result payload as a `data:` URL, because CSP (Content Security Policy) `img-src` defaults and many CDN referrer policies stop the widget's iframe from loading the external address. Some URLs may remain un-inlined, and for those the attribute `referrerpolicy="no-referrer"` on the `<img>` element serves as a fallback. This guidance is in the iframe-sandbox reference of the `build-mcp-app` skill, in Anthropic's mcp-server-dev plugin.